App Attest works only on a physical device. Neither the Simulator nor hardware lacking a Secure Enclave can perform it, so an iOS or macOS app running there can't use App Attest to authenticate to the Claude API. For development in the Simulator, the app should authenticate with an API key in its place.